An ML engineer at a developer-tools startup has been asked whether switching language models can make a measurable difference on security work, or whether the leading models all perform about the same. Semgrep's results, reported in Anthropic's case study, offer one data point. Semgrep, a cybersecurity company, runs its own task-specific evaluations, and GPT-4o had been its previous top-performing model. In two of the most important evaluations, Claude outperformed GPT-4o: by 16% in false positive detection and by 17% in component tagging. False positive detection means recognizing alerts that do not reflect a real security problem. These margins come from Semgrep's own tests against that one earlier model. The case study names Claude 3.7 Sonnet as a model Semgrep assessed but attaches no version number to the two figures.